"Ports: none" is what a greenhouse-automation company's status page prints for a sensor-gateway rule set for Claude in Slack, and a technician concluded that the rule matches nothing.

The page has the meaning reversed. It draws on Claude Tag's Activity Feed events for domain entries, `ccr_agent_proxy_rule_created` and `ccr_agent_proxy_rule_updated`, where an empty `ports` field means that the entry matches every port. At the other extreme, a long list of ports can be cut, and `ports_truncated` is then `true`. The page should print "all ports" for an empty list and flag a cut list as partial.

One caution applies: when an organization uses a customer-managed encryption key or couldn't be checked for one, these events leave out details of the change, with fields such as `hosts` and `methods` empty. The Claude Tag API (beta, Claude Enterprise only) can read the domain entry directly.